**Using a skill without Managed Agents**

Giving Claude a packaged skill in a Messages API request takes no agent, session or environment. Those belong to the Managed Agents surface (`client.beta.agents`, `sessions`, `environments`), which this path doesn't touch. A beta header isn't needed either, as the plain Python call shows:

```python
client.messages.create(
    model="claude-opus-5-6", max_tokens=16000,
    container={"skills": [{"type": "anthropic", "skill_id": "xlsx", "version": "latest"}]},
    tools=[{"type": "code_execution_20260521", "name": "code_execution"}],
    messages=[{"role": "user", "content": "Build a monthly expense spreadsheet"}],
)
```

The combination of the code execution tool and the `container` parameter is how the Messages API enables Agent Skills.